# A conversation about the parts of a Claude Haiku 5.5 migration that a rename misses

A developer who maintains a ticket-labeling job on Claude Haiku 3 asks a colleague about moving its Messages API calls to Claude Haiku 5.5.

**Developer:** Where does the work start?

**Colleague:** With everything a Claude Haiku 4.5 user has to do, such as recounting tokens and removing `temperature`, `top_p`, and `top_k`. Coming from Claude Haiku 3 or Claude Haiku 3.5, you then add a second set: model ID, code execution version, text editor version, stop reasons, trailing newlines, and prompts.

**Developer:** What changes with stop reasons?

**Colleague:** The `stop_reason` value says why a response ended. Your code has to handle two values in particular, `refusal` and `model_context_window_exceeded`.

**Developer:** And the newlines? My tool handler has this Python line, where `label` is a string parameter from the tool call:

```python
if label == "billing":
    queue = "finance"
```

**Colleague:** That comparison is exact. Claude 4.5 and later models, Claude Haiku 5.5 among them, preserve trailing newlines in the string parameters of tool calls, so `"billing\n"` wouldn't match. Allow for it:

```python
if label.rstrip("\n") == "billing":
    queue = "finance"
```

**Developer:** The prompt has worked for a long time. Can it stay?

**Colleague:** Review it. From Claude 4 onward, models communicate more concisely and directly, and they need to be told explicitly what you want. A prompt tuned for Claude Haiku 3 might leave things unsaid that Claude Haiku 5.5 needs spelled out.